**Q: Smallest valid plugin.json for Claude Code?**

It has one field. According to the plugin-structure skill in Anthropic's plugin-dev plugin, `name` is the only required field in the manifest, which is the file `.claude-plugin/plugin.json`:

```json
{
  "name": "plugin-name"
}
```

The value has three requirements. It must use kebab-case format, meaning lowercase with hyphens. It must be unique across installed plugins. It cannot contain spaces or special characters. The skill offers `code-review-assistant`, `test-runner` and `api-docs` as example names. Fields such as `version` and `description` are recommended metadata and are not required.